**Quick check before I propose this: does bringing our own certificates have different availability from MCP tunnels in Claude Enterprise?**

It doesn't. Using your own certificates has the same availability as MCP tunnels themselves, so if MCP tunnels are available to you, this option is too. The term covers both arrangements: creating your own certificate authority (CA), and additionally issuing your own server certificate for the tunnel stack's proxy.

Your proposal should still account for who does what. You create the CA, and an Owner or Primary Owner adds it in claude.ai. The stack needs a connect token, but it needs no setup token and no access to `api.anthropic.com`.